**Q: I've built agents before and like poking at tools directly before a model touches them. I believe the computer-use-best-practices demo lets me invoke its tools manually. Does it?**

It does. The demo, in Anthropic's claude-quickstarts repository, includes a development UI called the tool panel, which lets a user call each tool by hand without the model in the loop. Start it with:

```bash
python -m uvicorn dev_ui.tool_panel.server:app --reload
```

The demo's `first-run` skill, which guides new users through their first computer-use agent run, has Claude offer the tool panel under "Explore the dev UIs", one of the two follow-ups presented at the end of the walkthrough.